# Discarding a saved login and starting over in the MCP Inspector CLI

To start authorization over for an HTTP or SSE MCP server, the MCP Inspector CLI can throw away that URL's saved OAuth ahead of the connection. By default the authorization server is asked to revoke the grant as well, and `--no-revoke` leaves the grant unrevoked, as in the example below. Other transports are not supported. The flag that performs the reset is `--relogin`.

```bash
mcp-inspector --cli --transport http --server-url https://api.example/mcp \
  --relogin --no-revoke --method tools/list
```